Scott Wu, CEO of Cognition, the company behind the AI software engineer Devin, was asked in a Q&A with Anthropic where Cognition focuses as coding gets easier with AI. He answered that the growing ease of writing code changes what people pay attention to. In his words, "you actually start thinking about all the other parts of the process and how to really optimize this." His point was that easier coding moves thought toward the remaining stages of the software process.